`mcp_toolset` is one of two entry types under `tools` in the Field monitor quickstart for Claude Managed Agents; the other is `agent_toolset_20260401`. The `mcp_toolset` entry carries `mcp_server_name: notion`, a value identical to the `name` of the server declared under `mcp_servers` in the same `agent.md` frontmatter. The `agent_toolset_20260401` entry has only a `type` key.

```yaml
tools:
  - type: agent_toolset_20260401
  - type: mcp_toolset
    mcp_server_name: notion
```